# Design note: required parameters or defaults in an action template

In the email-agent demo of Anthropic's `claude-agent-sdk-demos` repository, the TypeScript Actions Specification (v2) splits a one-click chat action into a template and an instance. The template's `parameterSchema` determines what the chat agent has to supply when it creates the instance. Two example templates sit at opposite ends.

**Everything required.** The template `send-payment-reminder-to-acme.ts`, id `send_payment_reminder_acme`, emails a reminder about an overdue invoice. Three strings and one number (`daysPastDue`) are mandatory:

```typescript
required: ["invoiceNumber", "amount", "dueDate", "daysPastDue"]
```

The recipient is not a parameter at all, because accounts.payable@acmecorp.com is fixed in the handler.

**Nothing required.** The template `archive-old-newsletters.ts`, id `archive_old_newsletters`, archives newsletters from TechCrunch, Morning Brew and Hacker News. Its only parameter is the number `daysOld`, declared with `default: 30` under `required: []`. The handler states the fallback a second time:

```typescript
const { daysOld = 30 } = params;
```

**Where the values come from.** The agent creates an instance when it recognizes a specific need mid-conversation, for example after searching mail and discovering that Invoice #2024-001 is 15 days overdue. Conceptually it emits `{ type: "actions", actions: [...] }` in its chat response. In the conceptual example, the entry holds these fields:

- `instanceId`, such as "act_abc123", and `templateId`, such as "send_payment_reminder_acme"
- `label` and `description` for the user
- `params`, pre-filled with the template's values
- `style`, such as "primary"
- `sessionId` and `createdAt`

The two examples suggest a way to sort values for a new template. Details that differ per invoice are required parameters, a threshold with a usual setting gets a default, and values that never change for this user, such as the vendor address or the newsletter senders, live in the handler.